**Q: I'm new to Claude API user profiles. One of our customers is a charity. Is there a way to say what sort of organization it is?**

Yes. When you create the profile with `POST /v1/user_profiles`, set `entity_type` inside the `external_user_details` object. This optional field says what kind of entity the profile represents, and it has four values: `individual`, `business`, `non_profit` and `government`. For a charity, `non_profit` is the match, spelled with an underscore:

```json
{
  "external_user_details": { "entity_type": "non_profit" }
}
```

One version limit applies: requests under the legacy `user-profiles-2026-03-24` or `user-profiles-2026-08-18` beta headers cannot send `external_user_details`, so `entity_type` isn't available there.